**Q: When I ask the Kotlin MCP tutorial client something that needs a tool, who picks the tool and who runs it? I figured Claude calls the server itself.**

Claude chooses the tools, and the client runs them. The Model Context Protocol (MCP) Kotlin tutorial client gets the tool list from the MCP server and sends your query to Claude together with the tool descriptions. Claude decides which tools, if any, to use and returns its requests as `tool_use` blocks.

The client then executes every requested call through the MCP server. It replays the assistant turn, meaning Claude's full response including the `tool_use` blocks, and sends all of that turn's tool results back in one message rather than one message per tool. The tool descriptions are attached again on this follow-up request.